Listing open issues is a functional test for the GitLab connector in Claude Tag, the connector that gives Claude GitLab API access through a personal access token. In a channel where GitLab applies, ask Claude to list the open issues in one of your GitLab projects. With access configured correctly, Claude returns those issues and does not prompt for credentials. Choose a project that Claude's GitLab account can reach through group or project membership.